Cataloguing a donated box of books takes a library's agent about forty lookups, and each request used to carry every earlier result. The developer wants later requests to send only what is new.

Message threads, a beta feature of the Claude Messages API, keep a conversation on the server for a short time so that later requests carry only new messages. An agent built on the SDK's beta tool runner needs no extra code for this. The runner uses a thread by default when two conditions hold: the SDK release ships the thread helper (Python `anthropic` 2.2.0 or later, TypeScript `@anthropic-ai/sdk` 1.2.0 or later), and the platform supports threads.

Opting out happens when the runner is created. In Python the call is `tool_runner(..., thread=False)`, and in TypeScript it is `toolRunner({ ..., thread: false })`. A thread does not change pricing or rate limits.